Leaving a tool confirmation unanswered over lunch normally costs no runtime in Claude Managed Agents, since the waiting session is `idle`, a status that is as free of runtime charges as `rescheduling` and `terminated`. The outcome differs if the agent still has other work in progress while that call waits. The session then remains `running` and the runtime meter keeps going. This happens in sessions with async tools.